**Reusing a database client or API wrapper in a Java tool**

An application that already holds a database client or an API wrapper can let a Claude tool call it. With the Claude Java SDK's beta tool runner, which runs tools automatically, the tool's function is a lambda, so it can refer to such an object from the surrounding code. The example uses an application class named `StockService`, referenced inside the function of a `BetaRunnableTool`.

```java
@JsonClassDescription("Check how many units of an item are in stock")
static class CheckStock {
    @JsonPropertyDescription("Name of the item")
    public String item;
}

static class StockService {
    String count(String item) {
        return "12";
    }
}

void main() {
    StockService stockService = new StockService();

    BetaRunnableTool checkStock = BetaRunnableTool.of(
        CheckStock.class,
        input -> BetaToolResultBlockParam.Content.ofString(stockService.count(input.item)));
}
```